# How to list the top token consumers for a month

These steps use the Claude API's legacy per-user report, `GET /v1/organizations/analytics/user_usage_report`. You need a Claude Enterprise organization and an API key with the `read:analytics` scope.

**1. Set the start.** `starting_at` is required and inclusive, written as an RFC 3339 date-time with a timezone. It cannot precede 2026-01-01T00:00:00Z, and on the first page its UTC day must be no more than 456 days before the current UTC day.

**2. Set the end.** `ending_at` is exclusive, so use midnight of the following day. A range spans 31 days at most. If you leave `ending_at` out, it becomes now or `starting_at` + 31 days, whichever is earlier. A boundary in a minute's last second, such as 23:59:59, is treated as the start of the next minute.

**3. Choose the ranking.** `order_by` takes `total_tokens` (default), `output_tokens`, `requests` or `uncached_input_tokens`. `order` takes `desc` (default) or `asc`.

**4. Drop deleted users if you want.** `exclude_deleted_users=true` removes rows marked `deleted: true`; the default is false.

```http
GET /v1/organizations/analytics/user_usage_report?starting_at=2026-03-01T00:00:00Z&ending_at=2026-04-01T00:00:00Z&order_by=output_tokens&exclude_deleted_users=true&limit=100
```

**5. Page through the rows.** `limit` allows 1 to 1000 rows per page and defaults to 20. This request sets neither `group_by[]` nor `bucket_width`, so every user occupies one row; with either one, a user could take several. While `has_more` is true, send the response's `next_page` value back unchanged as `page`, which is an opaque cursor. Excluding deleted users can leave a page with fewer than `limit` rows, so a short page does not mean you have reached the end.